**How to handle pending and expired invitations on Claude Team and Enterprise plans**

Inviting someone to a Claude Team or Enterprise organization sends them an email invitation that expires after 21 days. A pending invitation, one the person hasn't accepted yet, takes up one of your available seats immediately. Organization Admins can manage members in Organization settings > Members, where both of the tasks below happen.

*To resend an expired invitation:*

1. Open Organization settings > Members.
2. Click the "Pending" tab.
3. Find the member and select the option to resend the invite.

*To revoke a pending invitation:*

1. Open Organization settings > Members.
2. Click the "Pending" tab.
3. Find the member and select "Remove from team."

The revoke command carries the same "Remove from team" label as the command for removing an existing member. For an invitation, you select it from the "Pending" tab.

*To invite back someone you removed earlier:* follow the same steps as for any new member, beginning with "Add member" in Organization settings > Members. Enter the email address the person had before, because their account history is maintained when they are re-added under the same address.

*One invitation follows a different route.* When Anthropic provides a new Claude Enterprise organization, it invites the Primary Owner, the role that only one person per organization can hold. That first invitation is subject to the same 21-day expiration. A Primary Owner whose initial invitation has expired should reach out to their account manager.